Marta runs a small catering company and keeps her clients, venues and leads in Attio, a CRM (customer relationship management system). She already drafts menus and quotes in Claude, and she wonders whether she can reach her client records from the same place.

The Claude marketplace has a listing for Attio at https://claude.com/marketplace/plugins/attio. Its one-line summary reads: "Search, manage, and update your Attio CRM from Claude". That covers three kinds of work she does on client records: finding them, keeping them in order, and changing them.

To set it up, Marta opens the Attio listing and selects the "Add to Claude" button, which opens in a new tab. The same listing names the tools that come with the integration, among them search-records for searching and update-record for updating.